**Q: Lock files are just text, so I figure the claude-code-setup plugin is fine with Claude Code editing `package-lock.json` by hand. Right?**

No. The plugin's claude-automation-recommender skill recommends the opposite: a PreToolUse hook that blocks direct edits to lock files. Hooks are commands that run automatically in response to Claude Code events, and the reason given for this one is that lock files should only change via the package manager.

The skill detects JavaScript lock files from `package-lock.json`, `yarn.lock` and `pnpm-lock.yaml`. It also detects other lock files from `Cargo.lock`, `poetry.lock` and `Pipfile.lock`. The presence of such a file is what leads it to recommend the blocking hook.